Who shuts the driver down when the tool runner isn't used? In Anthropic's example loops for Claude's beta browser toolset, the loop's own code does. The Python SDK version indents the entire conversation under one statement, so that leaving the block closes the example driver `MyBrowser`:

```python
with MyBrowser(backend, url_policy=url_policy) as browser:
    ...  # request loop
```

TypeScript reaches the same end by wrapping the loop in `try` and placing `await browser.close()` in `finally`. The Python mechanism is a context manager.